`anthropic.types`, a module of the Anthropic Python SDK, exports typed helpers for the blocks of a Claude Messages API conversation that involves search results:

```python
from anthropic.types import (
    SearchResultBlockParam,
    TextBlockParam,
    ToolResultBlockParam,
    ToolUseBlockParam,
)
```

`SearchResultBlockParam` builds a `search_result` block, which carries your content for citation. `TextBlockParam` builds a `text` block, used both for a question and for the passages within a search result. `ToolUseBlockParam` represents the assistant's `tool_use` call, and `ToolResultBlockParam` represents the `tool_result` sent back in a user message, whose `content` can hold search results.